**Q: I've followed Anthropic's research for a while and know they have an automated tool that looks at patterns in Claude conversations. Did Anthropic Interviewer replace it?**

Anthropic Interviewer was built as a complement to tools like that one, not as a replacement. The two work in different ways. Anthropic's automated AI analysis tool analyzes patterns within conversations with Claude. Anthropic Interviewer is a research survey tool, powered by Claude, that conducts detailed user research interviews and collects people's responses.

Interviewer runs on the Claude Free, Pro and Max plans. Commercial products such as Claude for Work and the Anthropic API do not currently have it.